**Q: I keep seeing "prompts" listed as something an MCP server can offer. Isn't a prompt just whatever the user types? What does the server have to do with it?**

In MCP (Model Context Protocol), a server can supply prompts of its own. These are pre-built, high-quality instructions that the server defines ahead of time, and a client can use one instead of writing a prompt from scratch. They work like carefully crafted templates. A server that manages documents, for instance, might offer a prompt named "format" that holds detailed instructions for rewriting a document in Markdown. Because the server's author has written and refined that text, it tends to give better results than what users might come up with on their own.